Porting session-creation code for Claude Managed Agents (beta) from Python to another SDK language means renaming some fields. Python seeds a new session through `initial_events` and picks the agent through `agent`. A developer moving to Go or C# capitalizes both, ending up with `InitialEvents` and `Agent`. Someone moving to Java or PHP writes the list of opening events in camel case with a lowercase first letter, which gives `initialEvents`.